**Q: I'm writing a script to pull the Activity Feed from our Claude Console org. Any admin key will do, right?**

The key's creation time matters. The Activity Feed is the set of activity records that you read through the Compliance API. A Console Admin API key, the credential that manages a whole Claude Console organization, can read those records if it was created after the Compliance API was turned on.

Compare the date your key was made with the date the Compliance API was enabled. When the key is the older of the two, get a new one created and give that to the script. Only admins can create Console Admin API keys, so you may need to ask one.